**Questions and answers: is the Yardi Deal Manager plugin for Claude relevant to your role?**

*What is it?*
It is a plugin listed in the Claude marketplace under the name Yardi Deal Manager. The plugin connects a user's Yardi Deal Manager data to Claude, lets the user query that data in conversation, and surfaces insights about the commercial leasing pipeline.

*Who was it built for?*
The marketplace listing names leasing teams, brokers, asset managers and property owners. It addresses members of those four groups who need timely, reliable insights to make confident decisions.

*How many tools does it have, and what do they cover?*
There are 14 listed tools, and each name carries the prefix `dm_`. Together they cover six areas: deals, object details, pending tasks, proposals, reports and tenants.

*Does it include reporting?*
Yes. Three of the 14 tools are reporting tools:

```
dm_reports_get_activity_report
dm_reports_get_leasing_activity_report
dm_reports_get_leasing_expiry_report
```

Their names refer to an activity report, a leasing activity report and a leasing expiry report. The first two names differ only by the word `leasing`, so they are easy to confuse, yet they are separate tools.

*How can a reader judge the fit?*
Three checks follow from these facts. The first is whether the reader has Yardi Deal Manager data, since that data is what the plugin connects to Claude. The second is whether the reader belongs to one of the four named groups. The third is whether the reader's questions fall within the six areas that the tools cover.